A firm associate setting up Anthropic's litigation-legal plugin is asked about case work: the context of the matter, case theory and pivot fact, a seed brief written in house style, and how eDiscovery and privilege logs are set up. Counsel working in-house gets questions on other topics, namely the portfolio of matters, outside counsel oversight, reserve methodology and reporting to the board or audit function. Both sets of questions are role paths within the `cold-start-interview` skill in the anthropics/claude-for-legal repository on GitHub.